Every time a department at Lena's retail company proposes an AI agent, the review meeting splits into two camps: allow it or block it. Lena, the security architect, wants a way to discuss these proposals that produces something more useful than a vote.

The on-demand Anthropic webinar "Secure the Advantage: A CISO's Guide to Agentic AI" teaches a mental model for evaluating agentic use cases, where the AI system can take actions on its own. The method is to break a request down into specific actions, scopes and blast radii, the last being how far damage could spread. Anthropic's reason is that these are pieces a reviewer can actually reason about, unlike a binary "AI yes or no" decision. Jason Clinton, Deputy CISO at Anthropic, is the featured speaker.